**One row in thousands broke my JSON loader**

*We run a big extraction job through Claude's Message Batches API with structured outputs. A single result marked `succeeded` didn't fit our schema. How is that possible?*

It's uncommon but possible. When a batch request uses structured outputs, the feature for getting responses that follow your schema, a `succeeded` result might in rare cases not match that schema. The result type says that the request was successful and includes a message, which is a separate matter from schema validity.

Check the stop reason before you use any such result. It appears as `stop_reason` in the result's message. On models later than Claude 5.5, a stop reason can tell you when the mismatch happened.